sec-default, the organization security mod built into Claude Code, applies managed deny rules to the session's tool pool at the `tool.list` event. A `permissions.deny` entry in managed settings that is a whole tool, or that names a server, comes off the answer. That removal covers a name a hook added if it reads as the denied one. It happens in every case but `allowModsToOverrideDenyRules`.